# Worked example: one custom tool round trip in a Claude Managed Agents session

An agent with a custom tool, `get_latest_version`, is asked about a package. The Python SDK code below starts the session through `initial_events`, so it is created already running, then answers the tool call. `agent` and `environment` already exist, and `BETAS` is your `betas` value.

```python
session = client.beta.sessions.create(
    agent=agent.id,
    environment_id=environment.id,
    title="OTel cookbook demo",
    initial_events=[{"type": "user.message", "content": [
        {"type": "text", "text": "Find the latest version of `acme-billing`."}]}],
    betas=BETAS,
)
pending, done = {}, False
while not done:
    with client.beta.sessions.events.stream(session.id, betas=BETAS) as events:
        for event in events:
            if event.type == "agent.custom_tool_use":
                pending[event.id] = event
            elif event.type == "agent.tool_use":
                print(event.name, event.input)
            elif event.type == "agent.message":
                print("".join(b.text for b in event.content if b.type == "text"))
            elif event.type == "session.status_idle":
                if event.stop_reason.type != "requires_action":
                    done = True
                    break
                results = []
                for event_id in event.stop_reason.event_ids:
                    call = pending.pop(event_id)
                    output = get_latest_version(**call.input)
                    results.append({
                        "type": "user.custom_tool_result",
                        "custom_tool_use_id": call.id,
                        "content": [{"type": "text", "text": output}],
                    })
                client.beta.sessions.events.send(session.id, events=results, betas=BETAS)
                break
```

The first stream delivers an `agent.custom_tool_use` event with an `id`, `name` and `input`, which the loop stores. Then `session.status_idle` arrives with the stop reason `requires_action`: the agent is waiting, and `stop_reason.event_ids` names the pending calls. Each output goes back as a `user.custom_tool_result` whose `custom_tool_use_id` is the ID of the matching event.

Sending those results starts the second turn, so the loop breaks and opens a new stream. There, a tool such as bash appears as `agent.tool_use` and reply text as `agent.message`. Any stop reason other than `requires_action`, such as `end_turn` or `retries_exhausted`, ends the loop.

With OpenTelemetry tracing on (beta, names may change), this run yields two `anthropic.sessions.events.stream` spans, one per opened stream.